Which call fetches work items for a dispatcher on a Claude Managed Agents self-hosted environment? That depends on the SDK language. A Go dispatcher passes an `environments.WorkPollerOptions{...}` value, along with `ctx` and `client`, to `environments.NewWorkPoller`. A TypeScript dispatcher imports from `@anthropic-ai/sdk/helpers/beta/environments` and writes `new WorkPoller({client, environmentId, environmentKey, autoStop})`. A Python dispatcher calls `client.beta.environments.work.poller(...)`. Each of these gives you the mid-level work poller, meant for running every session in a container of its own.